**Cost attributed to an identity versus cost authenticated by a key**

Requests made with one API key can be attributed to a user, to a service account, or to the key itself, and the Claude API's cost analytics filters treat these cases differently. Capturing all the requests a key authenticated takes `api_key_ids[]`. Selecting by attributed identity takes tagged IDs (`user_...`, `svac_...` or `apikey_...`), and there an `apikey_` ID leaves out whatever was attributed to a user or service account. On the beta Get Cost By Dimension endpoint, `GET /v1/organizations/analytics/cost`, that identity filter is `actor_ids[]`.